**Q: We launch next week. A teammate says domain verification for Sign in with Claude can wait until the moment we submit. True?**

That's risky, because a DNS change may need as long as 48 hours to take effect. When you publish an OAuth app for Sign in with Claude (beta), the Claude Console can ask you to show that you control the app's domain.

You don't have to wait for the submission dialog to get the record. The checklist on the app's page has a **Prove your domain** step that provides it early. The proof itself is a TXT record: add it wherever you manage the domain's DNS and click **Check**. In the submission dialog, click **Continue** once the domain shows **Proven**.